**I want my own animated GIF character on the claude-desktop-buddy instead of the text pets. That means reflashing the firmware, doesn't it?**

No reflash is needed. Drag a character pack folder, which holds a `manifest.json` and 96px-wide GIFs, onto the drop target in the Hardware Buddy window of the Claude desktop app. That window opens from Developer → Open Hardware Buddy…. The app streams the folder to the device over BLE (Bluetooth Low Energy), and the stick switches to GIF mode live.

To go back to the ASCII pets, use Settings → delete char, which reverts the claude-desktop-buddy to ASCII mode.